# How to run a safe editing session with Claude for Excel

These steps apply when you want Claude for Excel, the Excel add-in for Pro, Max, Team, and Enterprise plans, to make changes across a workbook.

**1. Consider where the file came from.** Downloaded templates, vendor files, and data imports can carry prompt injections, which are hidden instructions that try to trick Claude into actions you did not intend. Use the add-in only with spreadsheets that you trust.

**2. Begin from a trusted copy.** Before asking Claude to edit widely, start with a trusted copy of the workbook.

**3. State exactly what should change.** A request such as "Change the discount rate to 8% and update dependent calculations" names the input, the new value, and the scope. "Fix the model" names none of them.

**4. Read each confirmation.** Claude for Excel asks you to confirm a risky operation before it runs. Compare the proposed operation with what you requested, and take particular care when the file came from an external source.

**5. Review the changes before you finalize.** Do this every time. Check the edited cells, and verify that the outputs match your organization's standards as well as your own judgment.

**6. Add the check that the destination calls for.** Claude for Excel is not recommended for final client deliverables without human review, so a person should review the workbook before it goes to a client. It is also not recommended for audit-critical calculations without verification, so those figures need to be verified before anyone relies on them.